**Stopping or forcing the MCP Inspector's browser launch**

By default, the MCP Inspector's web client opens its UI in a browser at startup, and the CLI opens a browser only when attached to a TTY. One environment variable changes this, `MCP_AUTO_OPEN_ENABLED`. Set it to `false` to prevent any browser from opening. Set it to `true` when the CLI must auto-open and run interactive OAuth with no TTY available. The experimental `mcpdo` connection client reads the variable too, but it has no effect on the TUI.

```bash
MCP_AUTO_OPEN_ENABLED=false mcp-inspector --web
```